**Q: I came across something called Conductor in the Claude marketplace. What is it for?**

Conductor is a plugin listing in the Claude marketplace on claude.com, and its stated purpose is to "Analyze your brand presence and sentiment in AI". Technically it is an MCP (Model Context Protocol) server, meaning a service that exposes named tools to Claude, and the listing carries an "Add to Claude" button for connecting it. According to the listing, the server retrieves proprietary performance metrics about a brand's visibility, sentiment and rankings on traditional search engines and on AI search engines. The listing names 24 tools, among them `ai_brand_insights`, `ai_citation_insights` and `keyword_insights`.